**An output shape, a traffic change and a cap need different evidence**

Consider three edits to a Claude API application. Imposing an output shape alters what Claude writes throughout a task, and in an agent shorter replies change what happens next, so only the whole eval can measure the latency effect. A second edit works on the pattern of traffic, and its effect is visible in the logs. The third places a limit on long work, which can be judged by counting over runs that were already recorded.